**`StatusCode` and `ErrorCode()` in the Anthropic Go SDK**

`StatusCode` and `ErrorCode()` are two ways to narrow a `*anthropic.Error`, the error type of the Go SDK for the Claude API. `StatusCode` holds the HTTP status, so comparing it with `http.StatusTooManyRequests` detects a 429. `ErrorCode()` gives the error code, which names one specific cause of an error. The SDK has a separate constant for every code, such as `anthropic.ErrorCodeEnforcedSpendLimitReached`.

```go
var apierr *anthropic.Error
if errors.As(err, &apierr) {
	if apierr.StatusCode == http.StatusTooManyRequests {
		// HTTP 429
	}
}
```